**`control_failed` and the three results it can produce**

`control_failed` is the identifier of the Failed attestation value in Claude's Security posture results, and the Compliance API never returns such an attestation: `attestation` is `null` whatever the kind of control. Its effect shows only in `status` and `rating`. While it is in effect, a manual control reports `status` `failed`, and so does an automatic control whose check passes. An automatic control whose check already fails keeps the `status` its check produces. All three cases are rated `failed`.